**Mis-stored credentials: replace, revoke or look elsewhere**

A mis-stored credential, meaning an API key or token saved by mistake as a Claude Enterprise MCP tunnel's setup token, remains valid. What to do depends on its kind:

- **Connect token that an install uses:** replace it rather than revoking it.
- **Any other API key or token:** revocation cuts off its other uses, so look for those first, then have it revoked.
- **Setup token of another tunnel:** it is listed on that tunnel's page.

For research preview tunnels, these directions assume release 3.0.0 or later.